Two coauthors disagree over a line in their draft: "rank depends only on monomial support". One thinks it is obvious. The other wants a quick way to test it.

That sentence is the false lemma that illustrates Pattern 40, "One-line-proof-too-clean", in `verifier_patterns.md` from the math-olympiad plugin (anthropics/claude-plugins-official). The pattern states a proof's key step in full generality and tries a 2×2 counterexample. Here two matrices with the same support suffice:

```
[[1,1],[1,1]]    rank 1
[[1,1],[1,−1]]   rank 2
```

The support matches and the ranks differ, so the general lemma is false. In the file's example the specific case still held, for a different reason: sgn(π) = f(S)·g(T) factors. That factorization, not the claim about support, is the real proof.